**The "keep fixing until a check passes" workflow pattern**

"Keep fixing until a check passes" is a looping pattern for Claude Code dynamic workflows, the scripts Claude writes to orchestrate subagents. Each round runs a checker and fixes whatever failed. The loop has two exits: the check passes, or the fixes stop making progress. This example prompt uses a type check and defines the no-progress exit as two consecutive rounds:

```text
use a workflow to run tsc --noEmit and keep fixing the reported errors until the type check passes or two rounds in a row make no progress
```